# On-call runbook: a resuming request failed

**Scope.** Agents on the Claude API that use Resumable Messages (beta, header `resumption-2026-10-08`). In this feature, a long turn pauses and returns a resumption token, and a resuming request sends the token back so that Claude continues.

**1. Was the request cut off by our own client?** Look at any limit that the HTTP client places on the duration of a whole request. The server timeout is one of the points at which the API can pause a turn. A client limit has to match or exceed it, so that the client is still waiting when the response comes. Raise the limit before trying again.

**2. Did the request carry the tool state correctly?** Two rules apply. A `tool_use` block that was complete in the paused response goes back in the `assistant` message with no `tool_result` attached. If any response of the turn returned a `container`, the container ID travels with the token.

**3. Is it acceptable for server tools to run twice?** Resending the request can execute server tools again. Find out which ones the agent has enabled and what a second run would do.

**4. Is there budget left?** Every request that the API serves is billed, and a retry is one more request. Count it against the budget set for the turn, alongside the first request and each earlier resuming request. If the agent has no such budget, add one, because a turn can pause many times.

Retry only after all four checks pass.